**Activity types to filter on for labeled uploads?**

Three of them. In the Activity Feed of Claude's Compliance API, these activities can carry the Microsoft Purview sensitivity labels that a file had at upload:

* `claude_file_uploaded`
* `claude_project_file_uploaded`
* `claude_project_document_uploaded`

The labels appear in a `purview_sensitivity_labels` field. Expect one gap: the Activity Feed leaves out `label_name`, the label name stored in the file. Get file metadata and Get chat messages can return that name, so the feed gives you less detail per label than they do. You still get `label_id`, the label's GUID, on every label entry. Labels are in beta for Claude Enterprise organizations, and some organizations don't get them.